**I assumed `api.anthropic.com` was only needed for the first install of our Claude Enterprise MCP tunnel, so I was going to close it permanently. Any reason not to?**

Yes: the first install isn't the only time it's needed. In the Claude Enterprise MCP tunnel stack, the setup component, named `setup`, connects to `api.anthropic.com` over TCP 443 on every run that uses a setup token. That includes a later replacement of the CA (certificate authority). If you remove the rule after the initial deployment, you will have to restore outbound 443 TCP access to `api.anthropic.com` before you run `setup` with a setup token again. The tunnel client's runtime connections go elsewhere, to `elm.relay.anthropic.com` and `maple.relay.anthropic.com`.